If you expect to redirect Claude often, or you don't yet know which approach is right, you need to see what it is doing and adjust as it goes. Waiting for a finished result from a Claude Code cloud session, which runs on cloud infrastructure, serves that kind of task poorly. Immediate feedback comes from running Claude Code as a local session, and you can do that in your IDE, your terminal, or Claude Desktop.